A Pro subscriber running Claude Code v2.1.271 or later who has never touched the setting gets dynamic workflows aimed at fewer than 5 agents, while everyone else gets a target of fewer than 10. Those are the `small` and `medium` defaults of the workflow size guideline. To see which applies before choosing your own, read the `Running in background` line of a workflow, which states the active size, or the `/config` row, which marks the value as default.